The meta block in the teacher guide produced by Anthropic's `k12-check-for-understanding` skill (repository `anthropics/k12-teacher-skills`) has six label-and-value rows in a fixed order: Standard, Grade, Rigor, Learning goal, Prerequisite standards and Leads to. Standard holds the CCSS code with the verbatim standard language from the retrieval. Rigor is Conceptual, Procedural, Application or Mixed. Prerequisite standards lists 1–3 codes, each with a short gist, and Leads to lists 1–2 codes. Row contents follow the skill's `references/math.md`. The first row looks like this:

```html
<span class="meta-label">Standard</span>
<span class="meta-value">[CCSS code] — [verbatim standard language from the retrieval]</span>
```